4,000 characters per field and 500 events per page are the ceilings that `list_events` applies in the TypeScript MCP server for Claude Managed Agents (anthropics/claude-quickstarts). They sit alongside two other measures: agent output comes back wrapped in a JSON text block, and tool descriptions never vary, being fixed strings. The reason is that a backend agent may have read web pages or repository files before replying. The quickstart therefore regards whatever `list_events` and `wait_for_idle` pass to the chat-side model as untrusted text, to be handled as data.